**Q: Rejected requests on 200K models, fuzzy recall on 1M models. Two separate bugs to fix?**

One underlying problem with two symptoms. In the Claude Cookbook's baseline agent run (March 20, 2026), which used no context management, the context filled with hundreds of thousands of tokens of file content, most of it already processed and noted by the agent. The window size only decides how the failure surfaces. On a 200K-token window, the Claude API rejects the next request and the task ends mid-phase. On a 1M-token window, the agent carries on, but context rot (worsening recall as the token count grows) erodes what it can retrieve from early documents.